A release of the MCP tunnel stack for Claude Enterprise is identified by two things: its version and its digests. Anthropic lists both under "Releases." During an install or upgrade, Helm, cluster nodes and Docker connect to `us-docker.pkg.dev`, or to your own registry mirror, over TCP 443. For verification before an install or upgrade, cosign connects to `us-docker.pkg.dev` and `tuf-repo-cdn.sigstore.dev`, also on TCP 443.